CData Connect AI, according to its Claude marketplace listing, connects Claude to 350+ enterprise data sources so that Claude can read, write, and act on them in real time. The listing names Salesforce, Snowflake and NetSuite as examples. All of this access runs through one fully hosted remote MCP (Model Context Protocol) server, as the listing describes it.